**My Claude moderation prompt tested well before launch, so I'm done evaluating it, right?**

No. Evaluation of a Claude content moderation system should continue in production. Assess its performance regularly by tracking metrics such as precision and recall. Precision is the share of flagged messages that truly violate your policy, and recall is the share of violating messages that the system catches. Use the results to refine three things iteratively: your moderation prompts, your keywords and your assessment criteria. Content moderation is a classification problem, so the techniques in the Claude Cookbook's classification recipe also apply when you measure the system's accuracy.